**Q: Plugin's uploaded. How do I get it into channels for Claude Tag?**

An admin has two ways to attach it. One is through a bundle, a grouping of items such as repositories and plugins that is listed on the **Bundles** tab under **Claude's access** at `claude.ai/admin-settings/claude-tag`. On the bundle's page, select **Add**, then **Plugin**, and pick the one you uploaded. The plugin then applies wherever that bundle applies.

The other way covers all of Slack: add the plugin from the **Skills and plugins** tab under **Claude's access**. One of these steps is required, since a freshly uploaded plugin only sits in the organization's catalog without being attached to anything.